Parallel tool use, Claude's ability to call multiple tools in a single response, is offered through two APIs on the Claude API, Claude Platform on AWS, and Claude Models on Google Cloud (Anthropic managed). In the Messages API its status is available. In Managed Agents its status is beta. Both APIs support it for all models on these three platforms.